**Routes for managing key registrations**

*Need the route-to-permission map for external keys. Claude Models on Google Cloud (Anthropic managed).*

Five IAM permissions manage your organization's encryption key registrations, spread over two paths:

```
POST   /v1/organizations/external_keys                      externalKeys.create
GET    /v1/organizations/external_keys                      externalKeys.list
GET    /v1/organizations/external_keys/{external_key_id}    externalKeys.get
POST   /v1/organizations/external_keys/{external_key_id}    externalKeys.update
DELETE /v1/organizations/external_keys/{external_key_id}    externalKeys.delete
```

The collection path handles creating and listing, and the path with a key ID handles reading, changing and deleting one registration. An update is a `POST` to the key's ID. All five permissions belong to `roles/claude.admin` and to no other predefined role, so even the two `GET` routes are closed to `roles/claude.user` and `roles/claude.viewer`.